A sports-league scheduling product sends some Claude requests to the Global endpoint on Google Cloud and the rest to the US multi-region endpoint. Its developer expects a single US bucket to hold retained data for both.

Enterprise Frontier Safeguards (EFS) on Claude models on Google Cloud (Google managed), in beta (Preview), counts these as two regions. A region in EFS is a group of endpoints, and every region in use needs a bucket of its own in a fixed location:

- `global` covers Global endpoints, with its bucket in `us-east4`.
- `us` covers US multi-region, with its bucket in `us-west3`.
- `eu` covers EU multi-region, with its bucket in `europe-west4`.

This product therefore needs one bucket in `us-east4` and another in `us-west3`. Using a regional endpoint requires asking the Anthropic account team first.